To let Claude Code pull real sprint and issue data from Linear into a productivity report, Linear has to be connected as an MCP server first. That connection is made by entering the following in a terminal:

```bash
claude mcp add linear -s user -- npx -y mcp-remote https://mcp.linear.app/sse
```

This step is the stated prerequisite of the Claude Code ROI report generation prompt, found in report-generation-prompt.md in the claude-code-monitoring-guide repository.